**Safety and audio handling in Claude voice mode**

Voice mode lets a person speak to Claude and hear it answer. Anthropic has built several safeguards into the feature, and it handles the recorded audio in a defined way.

The first safeguard concerns voices. Users select from a limited, preset collection, which prevents voice cloning and impersonation. The system is specifically designed not to mimic particular individuals and not to personalize its voice output. A second measure points the same way: voice mode is generative by design, meant to produce original responses instead of reproducing text exactly or imitating specific speech patterns. Third, speaking aloud does not change the rules. Anthropic's usage policy is fully enforced in voice mode, and all of the standard systems for detecting model misuse and enforcing the policy actively monitor these interactions.

Audio is not retained by default. Speech is turned into text, the recording is deleted, and the transcript is stored in chat history in the same way as a typed chat. People on Free, Pro, Max and Ultra plans may opt to share their recordings to help Anthropic improve voice mode and dictation.

Conversations held on Apple Watch follow the sharing choice made on the iPhone. One setting behaves differently there. When the iPhone is set to "Ask each time," the watch presents no question, so nothing gets shared, and any recording is typically deleted within two days.